Tutors using a language-learning app report that the assistant sometimes fails to find the quiz builder. The developer's code catches HTTP failures around each Claude API call, yet the log for those sessions is clean and every status reads 200.

The app relies on the tool search tool, which Claude calls to discover deferred tools. A 400 status means the API couldn't process the request. A search that fails during execution is reported differently: the response is a 200, with the error in the body.

```json
{
  "type": "tool_search_tool_result",
  "tool_use_id": "srvtoolu_01ABC123",
  "content": {
    "type": "tool_search_tool_result_error",
    "error_code": "invalid_tool_input",
    "error_message": "Invalid regular expression pattern: missing ) at position 1"
  }
}
```

To catch these failures, scan the response content for `tool_search_tool_result` blocks, test whether `content.type` is `tool_search_tool_result_error`, and log `error_code` and `error_message`.